**I've got a practice case and a Claude account. What's step one?**

Upload the practice case study to Claude, then say what you are working toward. That goal might be interview prep, skill development in general, or learning proven frameworks for solving consulting cases.

Both parts belong in your opening message: the file gives Claude the case to work on, and the stated goal tells it why you are practicing. An opening line as short as "I'm practicing for consulting interviews," sent together with the uploaded case and your request for a practice setup, covers the goal.